Deciding on a Claude Enterprise member's request for a higher spend limit calls for two numbers: the limit that applies to them now and how much they have spent so far this period. A pending increase request in the Spend Limits API (Claude Enterprise organizations only) normally includes both, live, so no extra call is needed. They arrive in the request's `spend_summary`. Review code should allow for `null` there, which can occur when the summary could not be computed.